The interval setting at a car wash membership company has been changed three times this month. When the developer shortened it, most checks of the help desk came back empty. When she lengthened it, members with double charges waited to reach the billing team.

Her Claude ticket router is pull-based, meaning that its code pulls the latest tickets on a schedule and routes them at pull time. In that design the pull frequency is a trade-off in both directions: pulling too often might send unnecessary calls to the support ticket system, and pulling too rarely might make routing overly slow. She needs a frequency that avoids both extremes for her ticket flow.

If no setting satisfies her, the alternative is push-based integration, where the ticket system sends a webhook event to her routing service. That option depends on the ticketing system's APIs and requires exposing a public endpoint.